The `smb-onboard` skill in Anthropic's Small Business plugin lists the tool Claude should use in each accounting ledger to read country, currency and financial year:

- QuickBooks: `company_info`
- Xero: `get_organisation_info` and `get_organisation_financial_year`
- MYOB: `myob_get_financial_year_dates`
- NetSuite: `ns_getSubsidiaries`
- Zoho Books: `get_organization`

For NetSuite, the call gives country and currency, and Claude asks the owner for the year end if the connector does not expose it.